# Worked Example: Ordering a Gallery with the Zoom Meeting SDK

**Goal:** place the host first in gallery view, followed by two presenters, using the pattern in the Windows Meeting SDK guide of the partner-built Zoom plugin (anthropics/knowledge-work-plugins).

**Tool:** `ISetVideoOrderHelper`, which sets the gallery video order as a batch and suits arranging participant videos in a specific layout. It is available on Windows only, so all of the code sits inside `#if defined(WIN32)`.

**Reaching the helper:** the path starts at the `IMeetingService` pointer, `meetingService`. `GetMeetingVideoController()` returns the `IMeetingVideoController`, and `GetSetVideoOrderHelper()` on that controller returns the order helper. The same controller also hands out `IMeetingCameraHelper` through `GetMeetingCameraHelper(userid)` and `ICameraController` through `GetMyCameraController()`.

**Choosing positions:** numbering is 0-based, so the first gallery slot is position 0. The host gets 0 and the presenters get 1 and 2. The maximum is 49 positions.

```cpp
#if defined(WIN32)
IMeetingVideoController* videoCtrl = meetingService->GetMeetingVideoController();
if (!videoCtrl) return;

ISetVideoOrderHelper* orderHelper = videoCtrl->GetSetVideoOrderHelper();
if (!orderHelper) return;

SDKError err = orderHelper->SetVideoOrderTransactionBegin();
if (err != SDKERR_SUCCESS) return;

orderHelper->AddVideoToOrder(hostUserId, 0);
orderHelper->AddVideoToOrder(presenter1Id, 1);
orderHelper->AddVideoToOrder(presenter2Id, 2);

err = orderHelper->SetVideoOrderTransactionCommit();
if (err != SDKERR_SUCCESS) {
    // Commit failed
}
#endif
```

**Reading the code:** the ordering is a transaction in three steps. `SetVideoOrderTransactionBegin()` opens it and clears any order prepared earlier. `AddVideoToOrder` is called once per user with that user's ID and position. `SetVideoOrderTransactionCommit()` is the last step. The begin and commit calls each return an `SDKError`, which the example compares with `SDKERR_SUCCESS`, and the helper pointer is tested for null before its first use.